**Sending sound through MCP**

*New to the Model Context Protocol. Is there any way to represent a WAV clip, or is it text and pictures only?*

Audio has its own content type. In the MCP 2026-07-28 schema, `AudioContent` stands for audio provided to or from an LLM. Three fields are mandatory: `type`, set to `"audio"`; `data`, holding the audio encoded as base64; and `mimeType`, naming the audio format. You may add two optional fields: `annotations`, which are optional hints for the client, and `_meta`.

A WAV clip looks like this:

```json
{
  "type": "audio",
  "data": "UklGRiQAAABXQVZFZm10IBAAAAABAAEARKwAAIhYAQACABAAZGF0YQAAAAA=",
  "mimeType": "audio/wav"
}
```

Different providers may support different audio types, so WAV is an example rather than a format that works everywhere.